# Backlog triage: matching product requests to Claude Platform features

A recipe app for iPhone and Mac has six open tickets about its Claude-powered helper. Each ticket maps to something that Claude Platform offers.

**"Users want to photograph a handwritten recipe card."** This is vision, the feature through which Claude reads and analyzes images that an application sends.

**"The ingredient list must load into our database."** Structured outputs fits. The developer supplies a JSON schema, and Claude's response follows it.

**"Quick substitution tips don't need exhaustive treatment."** Effort is the control for this. It governs the number of tokens Claude spends on a response, so the team can give up some thoroughness to gain token efficiency.

**"Claude should check a user's pantry list, which lives in our backend."** A custom tool suits this ticket. Claude asks to call the tool, the team's own code runs it, and that code hands the result back.

**"A grocery partner exposes its tools on a remote MCP server."** The MCP connector links Claude to remote MCP servers so that it can call their tools. The team does not have to run an MCP client.

**"Which models can the app call if it uses App Attest?"** On January 5, 2027, iOS and macOS apps that use App Attest gained the ability to call Claude Opus 5.6 and Claude Fable models.

For later tickets, the platform also includes streaming, computer use, fast mode, prompt caching, thinking, web search and file handling.